Claude for Intune is available on Enterprise plans with SSO (single sign-on) set up for Claude. Anthropic stated this condition when it announced the app on October 5, 2026. The condition has two parts: the organization's plan is an Enterprise plan, and SSO has been set up for Claude. The app itself is a separate, managed Claude app for iPhone and iPad.